Cleanup can't begin at a dog-grooming booking service until the appointment-merging agent has really stopped. The developer sent the pause request, glanced at the console on the self-hosted Claude Managed Agents server, saw every session marked **Idle** and nearly started restoring records.

That label isn't the signal to use. The console can show sessions as **Idle** even while it labels the agent **Pausing…** or **Paused**. A pause takes time, and the agent's `status.type` tracks it, starting as `pausing`. He should rerun this Python SDK check until the type is `paused`, which usually happens within 30 seconds:

```python
client = Anthropic()

agent = client.beta.agents.retrieve("agent_local_011CYm1BLqPXpQRk5khsSXrs")
print(agent.to_dict().get("status"))
```

Even `paused` covers only what the server has recorded about the agent's own sessions, so he also checks which containers or pods still run.